**Someone deletes our KMS key by accident. Can Anthropic restore the data?**

*I'd expect the vendor to have some way of getting it back if we open a support ticket. Is that true for Claude?*

No. With customer-managed encryption keys (CMEK), Anthropic encrypts certain Claude data at rest using a key that lives in your own AWS KMS, Google Cloud KMS, or Azure Key Vault. Should that key be deleted, Anthropic has no way to recover the data it protects. This is among the commitments you accept when you set up CMEK, so decide before attaching a key who in your cloud account is allowed to delete it.